**Uncached input and generated tokens in a Claude dream**

Some of the input that a dream processes never touches the prompt cache, being neither written to it nor read from it. The beta Claude Dreams API, whose dreams are asynchronous jobs that reorganize a memory store using past sessions, reports that uncached portion in `usage.input_tokens`, apart from the cache counts `cache_creation_input_tokens` and `cache_read_input_tokens`. The text that the model produces while doing the job is tallied separately again, in `usage.output_tokens`.